**`recommendation` while questions are open**

`recommendation` on the intake form of Anthropic's claude-for-manufacturing plugin is never withheld because questions are still open. It is scored on what is known and marked provisional:

```yaml
recommendation_provisional: true
```

The companion field `would_change_recommendation` names the specific answers that would move it. Under the intake form contract, a null recommendation means the skill could not score at all; it does not mean the skill is waiting.